The `models` field of a Rate Limits API entry lists every model ID and alias that counts against a group's limits, provided the entry's group type is `model_group`. Searching these lists shows which rate limit group any Claude model string falls under. For all other group types the field is `null`. In this example, Claude Opus 5.5 and Claude Opus 5.6 share one entry's limits.

```json
{ "models": ["claude-opus-5-5", "claude-opus-5-6"] }
```